`Anthropic::EnumOf` and `Anthropic::UnionOf` look alike but answer different needs in Claude Ruby SDK models for structured outputs, the feature in which Claude's response follows a JSON schema. The brackets of `EnumOf[:a, :b]` list values, and the field takes one of them. The brackets of `UnionOf[T1, T2]` list types, the field may be any one of those types, and the schema expresses it as `anyOf`.

```ruby
class Shipment < Anthropic::BaseModel
  required :mode, Anthropic::EnumOf[:air, :sea]
  required :weight, Anthropic::UnionOf[Float, String]
end
```